Set `ANTHROPIC_WORK_SECRET_FILE` to a file path, not to the secret itself. On a self-hosted Claude Managed Agents server, it tells a production worker which file holds its work item's secret, the credential that the server accepts for one session only. Wherever the self-hosted sandbox setup would set `ANTHROPIC_WORK_SECRET`, use this variable with a file instead. Restrict the file so that the container's user is the only one who can read it.